A `{model}` placeholder in a gateway address shows a self-hosted Claude Managed Agents server where to insert the model ID. Two of the three request formats use it, `bedrock-invoke` and `vertex-raw-predict`; the remaining format is `anthropic-messages`. For `vertex-raw-predict`, the position is fixed, since the required ending is `/{model}:rawPredict`. Decide on `inference.gateway.format` first, then write the matching address in `inference.gateway.url` or its environment variable, `CMA_INFERENCE__GATEWAY__URL`. Both settings apply only with `inference.provider: gateway`.